**Where billing for a paid Claude plan is handled**

Billing for a Claude Pro, Max, or Ultra subscription depends on where the subscription was bought. A plan purchased on the web is managed inside Claude, on the Settings > Billing page. A plan purchased through Claude for iOS or Claude for Android is paid through the Apple App Store or Google Play, and the subscriber looks after both the payment method and the receipts in that app store account.

The purchase channel also settles how a person can pay. Web subscriptions accept credit cards and debit cards and nothing else. For mobile subscriptions, the Apple App Store or Google Play decides which payment options are on offer.

A web subscriber who needs a record of a payment opens it from the billing page. The route starts at the initials or name in the lower left corner of Claude, which opens a menu containing "Settings". Within Settings > Billing there is an Invoices section, and each invoice listed there has a "View" button that opens it.

Monthly API credits are shown in a third place. These credits are associated with Max, Ultra, and Team plans, and they are displayed in the Claude Console. The Billing page of the linked Console organization lists all credits, each with its amount and its expiry date. API usage is never charged to the Claude plan.

In practice, a Max subscriber who paid on the web and wants last month's invoice goes to Settings > Billing in Claude, while the same subscriber checking when a credit expires goes to the Billing page in the Claude Console.